# Decision guide: Claude Code's similar-sounding remote flags

The Claude Code CLI has several flags that deal with sessions reached from, or started in, another place. Two of them begin with `--remote` and do different jobs, so match the flag to the need.

**You want an interactive session that you can also drive from claude.ai or the Claude app.** Use `--remote-control`, or its short form `--rc`. It starts an interactive session with Remote Control enabled, the feature that adds that second point of control. A name for the session is optional:

```bash
claude --remote-control "My Project"
```

**You leave Remote Control sessions unnamed but want recognizable labels.** With no explicit name, Claude Code generates one whose prefix is your machine's hostname, for example `myhost-graceful-unicorn`. Change the prefix with `--remote-control-session-name-prefix <prefix>`, or get the same result from the `CLAUDE_REMOTE_CONTROL_SESSION_NAME_PREFIX` environment variable.

```bash
claude remote-control --remote-control-session-name-prefix dev-box
```

**You found `--remote` in an older command.** It is not the short form of `--remote-control`. `--remote` is a deprecated alias for `--cloud`, and the alias covers the existing-session form too. Write `--cloud` in new commands.

**You start a new session with `--environment` and need its checkout based on a particular branch.** Add `--ref <branch>`, which bases the new session's checkout on the named ref. It is used together with `--environment` and needs Claude Code v2.1.224 or later.

```bash
claude -p "Run the smoke test" --environment ccpool_abc123 --ref main
```